Signing tokens (JWTs) for a Zoom Video SDK app on Android calls for a secret that stays on the server. The partner-built Zoom plugin in Anthropic's knowledge-work-plugins repository names that secret `ZOOM_VIDEO_SDK_SECRET` in its Video SDK Android reference and lists it as required, with the condition that it is server only. The path to the value is Zoom Marketplace -> Video SDK app -> App Credentials.